**Q: I'm new to this. After upgrading the Zoom Video SDK in my Flutter app, I confirmed I can still join. Is that enough lifecycle testing?**

Joining covers only part of it. The upgrade checklist in the partner-built Zoom plugin (GitHub repository anthropics/knowledge-work-plugins), on its Version Drift page for the Flutter Video SDK, says to re-test the lifecycle as a sequence of five stages:

```
init -> join -> media -> leave -> cleanup
```

The lifecycle here means that ordered run of stages, beginning with init and ending with cleanup. Join is the second stage, so a test that stops there leaves media, leave and cleanup unchecked. This lifecycle re-test is the third of the checklist's five steps.